**I saved our Claude IP allowlist with no warnings. That means it validated our setup and nobody gets locked out, doesn't it?**

It validated one address: yours, at that moment. On save, the settings page for IP allowlisting (the beta feature that limits covered requests to listed IP ranges) compares the address you are connecting from with the list, so you don't shut yourself out immediately.

That check leaves out your servers and your teammates, and it can't cover wherever you connect from tomorrow. You need to list those networks yourself, including data centers, CI systems, offices, VPNs and proxies.